Technical writer Ravi enabled several skills and plugins on his claude.ai account and expected them in his terminal. They never appeared, so he has been copying folders by hand. His shell sets `DISABLE_TELEMETRY`, which stops Claude Code from fetching feature flags from Anthropic.

Automatic sync of claude.ai skills and plugins into terminal sessions normally needs that fetch. Ravi qualifies for an exception: if fetching was turned off with only `DISABLE_TELEMETRY` or `DO_NOT_TRACK`, sync still works on Claude Code v2.1.341 or later. He should upgrade and confirm that the other sync requirements for skills and plugins are met.

One gap deserves attention. While fetching is off, `claude plugin details` doesn't show a plugin's permissions, and the permissions warning doesn't appear when he installs or enables a plugin.